Daniel administers the servers for a regional retailer. A colleague has a notebook that asks Claude for a chart script and runs it immediately, and she wants it scheduled nightly on the company's reporting machine.

Her notebook follows the Claude Cookbook recipe "Using Haiku as a sub-agent" (March 13, 2024), where Claude Opus 5.5 writes matplotlib code and the final step runs it with Python's `exec`, a function that executes a string as code:

```python
exec(matplotlib_code)
```

The recipe itself warns against carrying that line into real use. It says that calling `exec` on model-written code outside of a sandbox is not good practice, and that it does so only for the demo. A sandbox is an isolated environment for running code that is not trusted. For production, the recipe treats model-generated code as untrusted and directs that it be executed in such an environment, so Daniel asks for one before scheduling anything.